**Managed Agents session budget: definition**

In Claude Managed Agents (beta, header `managed-agents-2026-04-01`), "session budget" is the name for an optional, hard limit on what one session may spend. You supply it when you create the session. From then on, the platform keeps pricing everything the session consumes at public list rates, and this continuously updated total is called the session's list cost. When the list cost reaches the budget, the platform issues no further model requests for that session. A model request already in flight at that moment still completes.